**Could a determined employee get around the label blocking we set up for Claude in Word and Outlook? I need a straight answer for our IT lead.**

Yes. Sensitivity label blocking in Claude for Excel, PowerPoint, Word, and Outlook helps prevent accidental use of content with a Microsoft Purview label that your organization blocks. It does not stop someone who deliberately works around it. Text that a person pastes or types, for instance, is not covered. The feature is available on Enterprise plans and applies to members signed in with an account in your Claude organization. Tell your IT lead that it guards against mistakes and should not replace the organization's own access controls.